**Q: Go dev here. Every Azure example I find passes `identity_token_provider`. What's the Go equivalent?**

Use `option.WithFederationTokenProvider()`. The option hands the Anthropic SDK your identity token (on Azure, a Microsoft Entra token) for Workload Identity Federation, so the SDK can exchange it for a Claude API access token and handle refresh. Each language spells it differently:

| Language | Option |
| --- | --- |
| Go | `option.WithFederationTokenProvider()` |
| Python | `identity_token_provider` |
| TypeScript | `identityTokenProvider` |
| C# | `IdentityTokenProvider` |
| Java | `IdentityTokenConfig` |
| PHP | `identityProvider` |
| Rust | `.identity_token()` |

Note that PHP omits "Token" from its name. Where the option takes a token provider, the SDK calls it again for each refresh.